**Q:** I summed `amount` across all our Claude Enterprise cost rows and it doesn't equal the invoice. Should I have used `list_amount`?

**A:** No, `list_amount` is the cost at list prices. In Usage and Cost Analytics API cost rows, including the beta reports by claude.ai project and project tag, `amount` is the cost after discounts and before any credits. It's the field to use for charging departments, but it might not match your invoice. A row with `amount` `"86400.000000"` and `list_amount` `"96000.000000"` (both in cents) means $864.00 after discounts against $960.00 at list prices. On a seat-based Enterprise plan, neither amount includes usage that seats cover.